**`is_error` set to `true`: marking a bash call as failed**

`is_error`, when set to `true` on a `tool_result` block, marks a tool call as failed. An application implementing the Claude API bash tool (`bash_20250124`) sets it in two situations: a command fails, or the bash session breaks. The block's `content` holds the error message, which tells Claude what occurred, and `tool_use_id` points to the call being answered.

```json
{
  "type": "tool_result",
  "tool_use_id": "toolu_01A09q90qw90lq917835lq9",
  "content": "bash: nonexistentcommand: command not found",
  "is_error": true
}
```